Uncontroversial facts are to be locked in before a witness turns defensive, so questions on role, tenure, responsibilities, reporting structure and interactions with key players always open the deposition. This background group is followed in the list by good facts, bad facts, impeachment and the pivot fact (the one the case turns on), all arranged around the case theory. Anthropic's claude-for-legal litigation-legal plugin sets out this arrangement in Step 3 of its `deposition-prep` skill.